An out-of-date tracker is worse than having none, according to the guidance Anthropic wrote for tracking live deals, so updates should happen at least once a week. The same guidance asks for early warning on slipping milestones to prevent surprises, and for a clean active view, achieved by archiving closed and dead deals separately. These instructions appear in the deal-tracker skill of the investment-banking plugin in the anthropics/financial-services repository.